A developer is moving a chess-coaching app from an earlier Claude model to Claude Fable 5.1. Her old code fixed a token allowance for reasoning on hard positions and tried to skip reasoning for quick rules questions. She is looking for the equivalent controls.

Claude Fable 5.1 has a single thinking mode, adaptive thinking, and it is always on. Under adaptive thinking the model itself decides how much to think. The manual allowance in her old code is extended thinking, the `budget_tokens` mode, which belongs to earlier models. On Claude Fable 5.1 the way to steer thinking depth is the `effort` parameter, whose default on the Claude API is `high`. Her requests run at `high` when she leaves the parameter unset, so `effort` is the setting to adjust when a rules question needs a different depth from a hard position.